**`MCP::Tool::Response.new` in the MCP Ruby SDK**

`MCP::Tool::Response.new` builds the result that a tool returns in the Ruby SDK for the Model Context Protocol (MCP). Its first argument, `content`, is a list of content items holding text for the model to read. The `structured_content` keyword carries the same data as JSON that matches the tool's output schema, so that applications can use it directly. The `get_alerts` tool in the Ruby weather server tutorial ends this way:

```ruby
MCP::Tool::Response.new(
  [{ type: "text", text: text }],
  structured_content: { alerts: alerts }
)
```